A veterinary clinic's Claude-powered assistant scores 91% on a developer's test run, yet the practice manager waves the figure away: she never saw the questions and doubts that they resemble what pet owners ask.

The `/claude-api build-eval` workflow has a required pause that prevents this outcome. An eval is a set of example inputs, a way to run the app on each one, and a way to grade each output. Before the work advances, the app's owner looks at the proposed inputs and says yes. That approval is the thing that makes the owner trust the final number. An eval built without it is technically runnable and practically ignored.

The developer's next move is to put the actual questions in front of the manager, ask whether they represent what the assistant sees, and hold further work until she agrees.